**Question:** Python dev here. Did Anthropic's SDK ever add anything to cut down the boilerplate around defining and running tools for Claude?

**Answer:** It did. On September 17, 2025, tool helpers launched in beta for the Python SDK and the TypeScript SDK. They simplified both creating tools and executing them, through two parts. The first was type-safe input validation for your tools. The second was a tool runner, which automated tool handling within a conversation. That launch named only those two languages, and the helpers were released as a beta. On November 24, 2025, both SDKs also gained client-side compaction, which manages conversation context through summarization when you use `tool_runner`.